Claude Managed Agents is built on eight building blocks. Agents are definitions with tools, personas and capabilities. Sessions are individual runs. Environments are sandboxes with packages and network controls. Tools include custom tools on the developer's back end. MCP provides connections to services like Slack and Asana. Memory is a store read before starting and written to when done. Outcomes are rubrics and graders. Multi-agent coordination lets coordinators delegate to specialists. Together they deliver a fully managed, stateful agent experience.